`GetBatchInference` is an IAM action on Claude Platform on AWS with two uses: reading a batch's metadata and downloading that batch's results. Three managed policies, `AnthropicReadOnlyAccess`, `AnthropicInferenceAccess` and `AnthropicLimitedAccess`, contain a `Get*` wildcard that includes it. Those policies therefore grant access to batch results as well as to batch metadata.